**Q: I made a custom role with the Claude Tag Admin permission, and now I'm hunting for a way to attach it to Priya. How does it get to her?**

Through a group. A custom role in your Claude organization applies to the members of the groups it's assigned to, and you have two routes.

For a new group, go to **Organization settings > Groups** and select **Add group**. Name it, pick the role under **Roles**, add Priya under **Members**, then select **Add group**.

For a group she's already in, open the role on the **Roles** page and add that group on its **Details** tab.

Her role type must also be **Custom** before the role applies. The **Claude Tag Admin** permission is an Enterprise plan feature.